One family holds stocks and bonds alongside several private fund positions, and each of those private holdings arrives on its own statement. Ahead of the annual review, their advisor faces an evening of lining the statements up by hand so he can show the family the whole picture.

The Alternative investments brief skill handles this job. It is one of the skills in the Claude for Financial Advisors plugin, Anthropic's single-install bundle of advisor skills and connectors, where each skill supports a specific moment in an advisor's day.

The skill pulls a household's alternative investments from iCapital or Addepar into a meeting-ready summary and shows them alongside the rest of the portfolio. That replaces the work of reconciling separate statements by hand. Both iCapital and Addepar are among the providers an advisor can choose to connect during the plugin's guided setup.